A wedding-seating planner has an annoying flaw: whenever a couple uploads late RSVPs, the app starts a brand-new agent run with the extra spreadsheet included, because the developer assumed files could only be supplied at the start.

That restart is unnecessary with Claude Managed Agents. A session (a run of an agent) can take an additional file while it is open. In the Ruby SDK, upload the file, then call `resources.add` under `client.beta.sessions` with the session ID as the first argument:

```ruby
require "pathname"

file = client.beta.files.upload(file: Pathname("data.csv"))

resource = client.beta.sessions.resources.add(
  session.id,
  type: "file",
  file_id: file.id
)
puts resource.id # "sesrsc_01ABC..."
```

The call returns a resource, the record of this attachment, and its ID begins with `sesrsc_`. Save that value, since detaching the file later takes the resource ID.